**Q: Does Claude Code in my terminal keep polling claude.ai for plugin changes all day? My teammate's install never seems to pick any up, either.**

It doesn't poll continuously. In a terminal session where you're signed in with your claude.ai account, Claude Code runs one background sync each time it starts. That sync downloads plugins that are new or updated and removes any that you or your organization turned off. If you switch a plugin on or off for your claude.ai account mid-session, the download or removal waits until your next start.

Have your teammate check the version first, because syncing in terminal sessions requires Claude Code v2.1.273 or later.